**Per-reply records for administrators**

The per-reply record is an entry that a self-hosted Claude Managed Agents server keeps for each model reply, for 45 days by default. An administrator uses it to work back from a reply to its session and to the people behind it. Conversation content is never part of the record. It consists of IDs, plus people's identifiers when single sign-on is in use, and those identifiers can be email addresses.